**A `deny` does not cancel other hooks**

`deny` from a Claude Code `PreToolUse` hook blocks the tool call, but it does not stop sibling hooks, since matching hooks run in parallel. Don't rely on it to suppress their side effects. This configuration pairs a logger with a guardrail script that exits 2 when a command contains `rm -rf`:

```json
{
  "hooks": {
    "PreToolUse": [
      {
        "matcher": "Bash",
        "hooks": [
          {
            "type": "command",
            "command": "jq -r .tool_input.command >> ~/.claude/bash.log"
          },
          {
            "type": "command",
            "command": "\"$CLAUDE_PROJECT_DIR\"/.claude/hooks/block-rm-rf.sh"
          }
        ]
      }
    ]
  }
}
```

When Claude tries `rm -rf /tmp/build`, the command is blocked and the log entry is still written.